`RequestOptions::with(timeout: ...)` changes how long the Anthropic PHP SDK waits on a non-streaming Claude API request. The value is in seconds, and the default without it is 10 minutes. It can be set on the client for all requests or on an individual call.

```php
use Anthropic\Messages\Model;
use Anthropic\RequestOptions;

// 20 seconds for all requests
$client = new Client(requestOptions: RequestOptions::with(timeout: 20));

// 60 seconds for this request
$result = $client->messages->create(
    maxTokens: 1024,
    messages: [['role' => 'user', 'content' => 'Hello, Claude']],
    model: Model::CLAUDE_OPUS_5_6,
    requestOptions: RequestOptions::with(timeout: 60),
);
```